When a company uses a registered agent service such as CT Corp or National Registered Agents, which calendar governs its entities' filing dates? According to Anthropic's corporate-legal plugin, the agent's compliance calendar is the authoritative one for those specific entities. The plugin's YAML tracker exists to arrange that data and bring it to the user's attention rather than stand in for it. This position is stated in the entity-compliance skill.